**I run a mid-sized company and we'd like outside help getting Claude purchased and rolled out. Does Anthropic keep a list of firms that do this kind of work?**

It does. Anthropic maintains a services and reseller partner directory, featured on its Claude partners page at claude.com/partners. The directory covers Anthropic's network of services partners and resellers, which help businesses with three things: buying Claude, deploying it, and building with it. That matches your situation, since you want help with both purchase and rollout. Take care not to confuse it with the Powered by Claude directory on the same page, which lists businesses that use Claude to build product experiences for their own customers.